An organization-shared environment in Claude Code is a cloud environment that opens read-only in the environment selector, so its network access can't be changed there. When such an environment blocks a host you need, ask an Owner to make the change. The Owner does it on the **Cloud environments** page in admin settings, at https://claude.ai/admin-settings.